A data analyst at a design agency is building a report on how many colleagues want a particular integration. His raw list shows the same designer twice, and he cannot find a unique key for each row.

Both observations match how the beta organization API of the Claude API defines the `BetaConnectorRequestRequester` object. The object represents one member's request for a connector, listed under its Connector Request. An entry stands for a request, so a member who asked again after a decision appears once per request. A designer who asked, received a decision and then asked again produces two entries.

The missing key is also expected, because a `BetaConnectorRequestRequester` has no ID. For his report, the analyst should read the number of entries as a count of requests. To count people, he needs to count a repeat requester only once.